An onboarding checklist at a furniture-assembly support company says: "Register the notification address now, and look up the credentials whenever we write the handler." The second half of that step won't work.

Creating a Claude Managed Agents webhook endpoint (beta) generates a signing secret, the value used to verify that a delivery is authentic. It is 32 bytes, starts with `whsec_`, and is shown only once, at creation. The checklist should say to store it securely right then.

To use the secret, set the environment variable `ANTHROPIC_WEBHOOK_SIGNING_KEY` to it. The Python SDK client reads the variable by itself:

```python
import anthropic

client = anthropic.Anthropic()  # reads ANTHROPIC_WEBHOOK_SIGNING_KEY from env
```

After that, `client.beta.webhooks.unwrap()` can verify each delivery's signature and parse the event.